**A valid token without enough permissions**

An IAM role missing `bedrock:InvokeModel` on Amazon Bedrock, a Google account without the Vertex AI User role on the Vertex AI project, or an LLM gateway token whose scope doesn't cover the model being called are the gaps to look for when the Claude for M365 add-ins authenticate but get refused. For the gateway case, the IT admin is the person to ask about the scope. The add-in reports such a permissions problem as 403 Forbidden or "Access denied".